**What's the folder layout in an EFS bucket, and can Anthropic edit our review responses?**

*I'm building a small viewer on top of our customer-owned bucket on Claude Platform and need to know what lives where.*

With Enterprise Frontier Safeguards (EFS, in beta) on Claude Platform, every kind of Transcript and Safety Case file has a dedicated prefix in your bucket:

- `transcripts/` holds Transcripts, which Anthropic writes.
- `review-cases/`, `review-summaries/`, and `review-notices/` hold Safety Case files, which Anthropic also writes.
- `review-responses/` holds your team's responses, and your team is the author.

On editing, the answer is no. None of Anthropic's roles can write a response, alter one, or delete one under `review-responses/`.